**Apart from the encrypt/decrypt block, what else is in the sample CMEK key policy for Claude Platform on AWS?**

Two more statements round out the sample for customer-managed encryption keys (CMEK). One gives your account root `kms:*`, and the other lets the service principal describe the key:

```json
[
  {
    "Sid": "AccountRootAdmin",
    "Effect": "Allow",
    "Principal": {
      "AWS": "arn:aws:iam::<AWS_ACCOUNT_ID>:root"
    },
    "Action": "kms:*",
    "Resource": "*"
  },
  {
    "Sid": "AllowClaudePlatformOnAWSDescribe",
    "Effect": "Allow",
    "Principal": {
      "Service": "aws-external-anthropic.amazonaws.com"
    },
    "Action": "kms:DescribeKey",
    "Resource": "*",
    "Condition": {
      "ArnLike": {
        "aws:SourceArn": "arn:aws:aws-external-anthropic:*:<AWS_ACCOUNT_ID>:workspace/*"
      }
    }
  }
]
```

The describe statement has a single condition, `ArnLike` on `aws:SourceArn`, with no compartment ID check. Wherever `<AWS_ACCOUNT_ID>` appears, substitute the ID of the AWS account that hosts your organization.